A permission rule or hook that was written for the Claude Code CLI also loads in a Claude Agent SDK agent that runs with default options. The reason is that both read configuration from the same three sources: user, project and local. This shared loading holds only while the options stay at their defaults, since a TypeScript or Python agent can restrict the sources. The rules and hooks themselves live in settings files, for example `.claude/settings.json`.